Where a Claude Managed Agents session runs inference, once its model has been overridden, depends on what the override contains. If it names a geo, that geo applies to the session, and session creation checks it against the workspace list `allowed_inference_geos`. If it names none, the agent's pin is cleared for the session and the workspace's default inference geo takes over, because the agent's `model` object was replaced in full. The field that decides between the two outcomes is `inference_geo`, set in the `model` object of `agent_with_overrides`.